**Adding staff who use a different email domain**

Some staff may have work addresses on a second email domain. Bringing them into the organization's Claude account on a Team or Enterprise plan takes a preparatory step, because their domain must be permitted to join before they can be added. The admin opens Organization settings and puts that domain on the list of email domains permitted to join, known as the allowed domains, and adds the people afterward.